**Q: How does the product-legal launch review decide how serious a finding is?**

It compares each finding with your company's own risk calibration table, which records what blocks a launch at that company and what is only informational. In Anthropic's claude-for-legal GitHub repository, Step 4 (Calibrate severity) of the product-legal plugin's launch-review skill tells Claude to check every finding against the table in `~/.claude/plugins/config/claude-for-legal/product-legal/CLAUDE.md`. Three kinds of match have set responses. A "usually FYI" match is noted and does not block. For a "usually requires work" match, Claude is to specify the work and estimate a timeline from the table. A "usually blocks" match is flagged prominently and routed according to the escalation table.